**The Compliance API and Claude Tag transcripts**

The Compliance API lets an organization read Claude Tag session transcripts. Claude Tag is Claude working inside a team's Slack channels, and a transcript is the record Anthropic keeps of each session. Two conditions apply: the organization must be on the Enterprise plan, and it must have the Compliance API enabled. Access runs through the API, since neither Slack nor the Claude Tag admin settings offer a page showing the individual messages people send Claude.